Five events can slip past an incremental read of Claude Academy enrollments in a Claude Enterprise organization (HIPAA readiness not enabled). Two are never reported, because the member's course record leaves the list: the member departs from the organization, or deletes their Claude Academy data. The other three might be missed: the member rejoins, an email address is changed, or a course gets a new title. All are limits of the Admin API's `updated_at_gte` filter on the enrollments endpoint.